**`web_search` lists: plain hostnames are preferred**

`web_search` in Claude Managed Agents (beta header `managed-agents-2026-04-01`) accepts two forms in `allowed_domains` or `blocked_domains`: a plain hostname like `docs.example.com`, and a hostname with a path suffix like `example.com/blog`. The plain hostname is the recommended form. The reason lies with the search provider, which matches a path suffix as a URL pattern rather than as a strict host rule.